**The "Available functions" paragraph in a gym's booking bot**

When a fitness studio's developer built a class-booking bot on the Claude API, she added a system-prompt paragraph headed "Available functions" that explains each tool in sentences. It repeats what the tool definitions already say about finding classes, reserving spots and cancelling.

That paragraph can be deleted. Tool schemas, the definitions passed in `tools`, already render into the request that Claude receives. Prose restating them only inflates the prefix, the opening portion of the request that is sent again on every call.

Timing needs a little care, because the deletion edits `system`. It should apply to new conversations only, where the app allows that. A conversation already in flight pays for a restarted prompt cache, and on models that run the preserved-thinking check, the thinking blocks in its history become invalid.